**The `outputs` field of a dream**

`outputs` points to the memory store holding the result of a dream, a beta Claude API job that reorganizes a memory store from past sessions. It is a one-item array whose `memory_store_id` is a new store when `output_behavior` is `create_new` and the input store when it is `update_existing`. The array is empty while the dream is `pending` and briefly after it starts `running`, and it can stay empty if the dream fails or is canceled before then. Only at `status` `completed` does the store hold the complete result.

```json
"outputs": [{"type": "memory_store", "memory_store_id": "memstore_..."}]
```